Wiping Anthropic's desk pet for Claude can be done in two ways. On a device that already runs the firmware, hold button A, then choose settings → reset → factory reset and tap twice. With PlatformIO Core installed, a previously flashed device should be erased before the upload:

```bash
pio run -t erase && pio run -t upload
```

A device with nothing to wipe needs only `pio run -t upload`. These steps apply to the firmware in anthropics/claude-desktop-buddy.